**`input_transformations` after an upgrade to Claude Fable 5.1**

`input_transformations` is a field in the Claude API response, and it comes back as `[]` when a conversation is upgraded from an earlier model to Claude Fable 5.1. The empty list reflects that the replayed `thinking` blocks (the model's recorded reasoning from past turns) were all accepted. Claude Fable 5.1 reads blocks produced by Claude Opus 5, by Claude Fable 5 and by other earlier models, so those blocks stay in the request, reach the model and count toward input tokens. No client change is required for the upgrade.